**Getting fullscreen for sessions that refuse to switch**

Aiko always launches Claude Code through a shell alias that adds a custom system prompt with `--system-prompt`. Each time she asks for the fullscreen display, she sees `Cannot switch renderers in this session`, and she has been retrying in every new session from the same alias.

Retrying there won't help. The `/tui` command restarts the Claude Code process to change renderers, and her session has a restriction that the restart can't carry over. The fix is to make the switch once in a session started without those restrictions. Aiko runs plain `claude` in her shell, then enters:

```text
/tui fullscreen
```

Claude Code saves the `tui` setting there, so every later session switches too. To go back, she runs `/tui default`, again in a session started without the restrictions.